Expires is the field in the Claude Console's Create key dialog where a user chooses a period for an Anthropic API key. The Claude Academy course "Building with the Claude API" recommends picking a period long enough to finish the course, and gives 30 days as an example. Depending on organization and role, not every field of the dialog is visible.